Someone who wants a web scraper but would rather describe it than write it can state the request in plain English and receive a Scrapy spider, the crawling program of a Scrapy project. That is the purpose of a plugin on the Claude plugin marketplace whose listing opens with the line "Turn plain-English prompts into production-ready Scrapy spiders." The plugin is called Zyte Web Data, and its fuller title is Zyte Web Data for Claude Code.